**Troubleshooting MongoDB tool results in the Claude Managed Agents fraud review example**

These entries apply to the Python host-side handlers in the Claude Cookbook's MongoDB Atlas fraud review agent.

**A new handler's result will not serialize.** A custom tool's result must reach the agent as JSON. Pass it through the cookbook's recursive `_jsonable` helper, which walks dicts, lists and tuples, converts `datetime` values with `isoformat()`, keeps str, int, float, bool and None unchanged, and turns any other type, such as a BSON `ObjectId`, into a string.

**The precedent search returns an empty list with an error.** The transaction does not exist. Both `get_transaction` and `hybrid_search_similar_frauds` report this in the result without raising, and the search tool's form is:

```python
{"error": "not_found", "transaction_id": transaction_id, "similar": []}
```

**A similar case is missing from the results.** The `hybrid_search_similar_frauds` tool runs a `$rankFusion` pipeline (vector plus full-text, MongoDB 8.0 or later) filtered to `DECIDED_STATUSES`, the statuses of decided cases. It queries with the transaction's own stored embedding and text, and it discards the transaction under review. Check the missing case's `status`, or raise `k` from its default of 5.

**Reranking appears to do nothing.** The handler `tool_hybrid_search_similar_frauds` defaults to `enable_rerank=False`. Turning the flag on widens the fetch to `k * fanout` candidates (`fanout=5` by default), but reordering also needs a reranker:

```python
if enable_rerank and reranker is not None and candidates:
    results = reranker(query, [c.get("text", "") for c in candidates], top_k=k)
    candidates = merge_rerank(candidates, results, top_k=k)
else:
    candidates = candidates[:k]
```

Here `merge_rerank` sorts on `relevance_score`, de-duplicates on `transaction_id` and stops at `k` results.